A help desk lead at a furniture retailer is clearing out a dozen old entries that allow or block requests in Claude Tag. Eleven disappear, but one call comes back with HTTP 400. He rechecks the URL for typos and finds none.

The entries are Bundle Domains, and he is calling the beta Claude API's Delete Bundle Domain method, `DELETE /v1/organizations/claude_tag/bundles/{bundle_id}/domains/{domain_id}`. The next step is to read `error.details.error_code` in the response body. If the value is `domain_read_only`, the Bundle Domain is read-only, and that is the reason for the 400. He should confirm the code before concluding this, because the method has two other codes with the same status, `bundle_attachment_not_supported` and `bundle_on_call`. His cleanup script can list read-only entries separately when it sees `domain_read_only`.